`inImmersive` and `inCamera` are the Layers API running contexts of the Zoom Apps SDK, the two in which a Zoom App has taken over the video rendering. As the partner-built Zoom plugin in Anthropic's knowledge-work-plugins repository describes them, `inImmersive` is a full-screen custom layout that replaces gallery view, and it is entered after `runRenderingContext`. `inCamera` is an overlay on the user's camera feed.